An admin deciding whether to release a Skill for Claude checks that it fires on the right queries only, runs correctly by itself, leaves other Skills unharmed, is followed accurately, and yields correct and useful results. In the enterprise evaluation of Agent Skills, these checks are called triggering accuracy, isolation behavior, coexistence, instruction following, and output quality. Each one should have an approval gate ahead of deployment.